Cowork skill counts in user activity, like the skill usage data of the Claude Enterprise Analytics API, are incomplete for organizations that use customer-managed encryption keys. A skill that Claude invokes without a slash command is counted. A skill that a user starts in Claude Code or Cowork by typing a slash command, such as `/skill-name`, is not. Anthropic omits some details of Claude Code and Cowork use to protect the organization's data, so these skill numbers can be zero or lower than actual use and should not serve as a measure of either product's use.